Before launch, a crowdfunding site's security reviewer asks one question about its campaign-management agent: could it ever approve its own request? Every sensitive call already needs a moderator's confirmation.

The answer depends on which secrets the agent's calls can use. With async tools in Claude Managed Agents (beta, header `managed-agents-2026-04-01`), the agent calls tools from scripts, and a script can act with any credential that its calls can use. Two kinds let a script confirm its own call:

* A Developer API key or a Claude API access token.
* A self-hosted worker's AWS or Google Cloud credentials.

The team should not give the agent a Developer API key or a Claude API access token. If the site self-hosts a worker, tool calls should run where they can't reach its cloud credentials or the cloud metadata server.